**Will old connector call counts be backfilled?**

*`connectors_used_count` looks low for October 2026 in Claude Enterprise Analytics API user activity. We run Cowork in the cloud. Will re-pulling later correct it?*

No, earlier dates aren't restated. The field counts successful connector calls made in Cowork cloud sessions, which run in Anthropic-managed environments instead of on the user's machine, but for dates before November 9, 2026 it misses most of them. That holds in both `cowork_metrics` and `chat_cowork_unified_metrics.sessions`. For organizations running cloud sessions, the counts rise on November 9 without any change in use, so don't compare totals across that date. Separately, the most recent available day can read low until the next day's data arrives.